`traceparent` in `params._meta` is sent by the Claude API to an MCP server under either of two conditions: your request carries a `traceparent` header, or an OpenTelemetry destination receives that request's spans. Turning off the header's sampled flag doesn't withhold it. The API passes the W3C value along with the flag still off, which lets the server tell whether to record spans of its own.